To find a lawyer before a renewal window closes, a non-lawyer can ask a professional regulator for a referral service, such as a US state bar, the SRA or Bar Standards Board in England & Wales, or the Law Society in Scotland, Northern Ireland, Ireland, Canada or Australia. Claude also writes a one-page summary to bring along: counterparty, term end and cancel-by date, price mechanism on renewal, the result of doing nothing, alternative vendors, and three questions for the attorney. Anthropic's renewal-tracker skill, in the claude-for-legal commercial-legal plugin, calls for both when no attorney has reviewed the decision.